**Is there a Code with Claude talk about someone building a whole science platform with Claude writing most of the code?**

The closest match is the Code with Claude session titled "Claude can code, experts still matter: building BioKEA's biodiversity stack." It presents how a scientist-founder built BioKEA's full biodiversity discovery stack, with Claude serving as the primary coding partner. The session description does not say what share of the code Claude wrote, so "primary coding partner" is the precise claim. The description covers the full stack, not a single script or feature, and the person who built it was a scientist who was also the founder.